Documents obtained through disclosure or discovery may carry limits on how they can be used, so Anthropic's litigation-legal plugin has Claude check their origin before starting work on them. For such documents, one of three things needs confirming: use inside the proceedings where they were disclosed, permission or consent, or public status. If none is confirmed, Claude is to raise this flag: "⚠️ Disclosed documents may have use restrictions. Confirm this use is permitted before proceeding." The check is written into the `/claim-chart` skill.